Two common questions about single-cell data are how big a cell type is and which cells a particular gene is active in. In the cell map that Claude sends when Claude Science is added, opened on a computer, selecting a cell type's name answers the first with a cell count, and also lists its marker genes. For the second, the user looks the gene up under **Gene**. A gene missing from the map is handled by asking Claude to add it.